A contractor inherits an older tool server built on the Model Context Protocol (MCP). Reading the code, she notices that it expects an opening exchange before anything else and then remembers things about the caller until the connection closes. She wonders whether the previous author overengineered it.

SEP-2575, "Make MCP Stateless", created on 2025-06-18, explains the background. At that time MCP was not stateless by default. The specification required an initialization handshake, an opening exchange that set up session state between client and server, and that state lasted as long as the connection did. The old code was therefore following the protocol of its day. SEP-2575 is a Final historical record, so before she rewrites anything she should check the current MCP specification and changelog for what is required now.